**When an admin hasn't made the plugin available yet**

Where an admin manages plugins for Claude Cowork, a particular plugin may not be available to add yet. That doesn't block a morning briefing. The user can leave out the plugin step and give Claude the briefing prompt directly, beginning "Run my morning briefing," since the prompt functions with no plugin installed. The step being skipped here is adding the Productivity plugin, which ships `/start` and `/update`.